A Claude organization data export, which Primary Owners of Team and Enterprise plans can run, leaves out the Word, Excel, PowerPoint, and PDF files that Claude creates. Users can get those files by downloading them from the chat while the files are still available. Enterprise organizations that use the Compliance API may also be able to retrieve them.